**`agent_toolset_20260401`**

`agent_toolset_20260401` is the `type` value of the `tools` entry that configures a Managed Agents agent's built-in tools. Use it to enable or disable groups of the tools available to the agent. Its optional `configs` array holds per-tool configuration overrides. The entry is sent to the Claude API's Create Agent endpoint, `POST /v1/agents`, which is in beta and needs `managed-agents-2026-04-01` in the `anthropic-beta` header.

```json
{
  "type": "agent_toolset_20260401",
  "configs": [
    {"name": "bash", "enabled": false}
  ]
}
```